**`/goal` and turns without tool use**

A `/goal` loop in Claude Code normally starts a new turn whenever the evaluator, the model that checks your completion condition, finds the condition not yet met. There is an exception. If Claude replies to the evaluator several turns in a row without using any tool, Claude Code halts the loop and hands control back to you. The goal remains set, and evaluation picks up again after your next prompt.